Readable thinking content from Claude Sonnet 5.6 has to be requested, because the model's `thinking` blocks are empty by default. The interface then prints `text` blocks together with the `thinking` blocks that have content, keeping the sequence in which they came. Asking for progress updates in the prompt is an additional option. The Messages API setting that fills the blocks is `display` in the thinking configuration, set to `"summarized"` or to `"updates"` (the latter requires the `thinking-display-updates-2026-08-18` beta header). Ruby names it `display_`; C# and Go name it `Display`.